**Letter to a new colleague: why the Go worker and the C# worker fail differently**

Hello Amara,

You asked why one oversized request produces two different failures. Both workers call Claude Opus 5.6 through the Claude API without streaming and ask for 100,000 output tokens.

The Go SDK returns an error whenever a non-streaming request sets `MaxTokens` above 21,333, and the Rust SDK does the same with `max_tokens`. The API has no such rule. The C# SDK never refuses for the models on the Claude models list, and neither do the Java SDK, the PHP SDK or the CLI. Our C# request therefore goes out and runs until its timeout.

That timeout becomes a real risk with heavy thinking. Responses take longer when Claude thinks, and a request with more than about 32,000 tokens of thinking can hit timeouts and connection limits. Such jobs belong in batch processing.

Batches raise a second question, because someone will ask whether they lift the output ceiling. A beta called extended output does raise it to 300K tokens in batches, but only for Claude Opus 4.6, 4.7, 4.8, 5 and 5.5, Claude Sonnet 4.6, 5 and 5.5, and Claude Haiku 5.5. Outside that beta, those models stop at 128K.

Our model is not among them. Claude Opus 5.6 has a 128K maximum with the beta unavailable, and that is equally true of Claude Sonnet 5.6 and Claude Mythos Preview. Claude Fable 5, 5.1 and 5.2 and Claude Mythos 5, 5.1 and 5.2 also top out at 128K and have no batches beta ceiling listed. Our 100,000 tokens fit on Opus 5.6, while a 200,000-token output would need a model such as Opus 5.5.

Best,
Tomas